Tracking KPIs and trend lines after a product launch calls for numbers that stay current, so the Data Science team builds an artifact fed by live data through connectors. The team keeps returning to it as its reference for the product, and new metrics are added by asking Claude. Kevin Martin's December 16, 2026 article about the Claude Code team describes this artifact, made with Claude Data, as a standing dashboard.